**Why administrators check a host before users connect to it from Claude Desktop**

Before people start connecting to a machine from Claude Desktop over SSH, an administrator should confirm that the machine meets the host requirements, and should do so for every host. The reason is where the software runs: Claude Desktop starts a remote server and the Claude Code engine on that machine. This arrangement is called an SSH remote session, and the machine that runs the two programs is the session's host.